A small team builds a recipe planner that renders in Claude as an MCP App. They want Claude to add a dish, remove a dish and rename the week's menu on screen, and nobody wants to write out three JSON Schema objects by hand.

`app.registerTool` in the MCP Apps SDK suits them. It registers an app tool, a tool that lets Claude change what the open app shows, and it takes the tool's input as a schema library object. They call it once for each tool, so three actions mean three calls in the script of the view (one rendered instance of the app's UI), placed before `app.connect()`.

The library must implement Standard Schema with JSON Schema output, such as zod 4.2 or later. They also need `@modelcontextprotocol/ext-apps` 1.7.0 or later and a bundled script. App tools aren't available in every organization or conversation.